While filling in a spreadsheet that pairs each Zoom permission with the endpoints it unlocks, a technical writer finds three rows she cannot complete. She wonders whether she skipped something.

She did not. In the classic OAuth scopes reference that ships with the partner-built Zoom plugin (anthropics/knowledge-work-plugins), these three scopes, meaning named permissions for an app, appear with a description and no associated APIs:

- `aic_archive:read:admin`, under Zoom AIC: "View all user's AIC archive files"
- `dialer:read:admin`, under Zoom Auto Dialer: "View Dialer"
- `dialer:write:admin`, under Zoom Auto Dialer: "Manage Dialer"

Neighbouring entries, such as the Zoom Account, Zoom Clips and Zoom Docs scopes, do carry an "Associated APIs" list. For her three rows, the writer records the scope name and description and notes that the reference names no API.